A client loop that quits at the first grading event can leave while the agent is still at work. In Claude Managed Agents (beta), the grader for an outcome (a task scored against a rubric) emits `span.outcome_evaluation_end` after an iteration, and on `needs_revision` the session keeps running. The loop draining the event stream should therefore break on the same test it uses without outcomes, shown here in JavaScript or TypeScript:

```javascript
event.type === 'session.status_idle' && event.stop_reason?.type !== 'requires_action'
```

This test is called the idle-break gate.